# Decision guide: which version do your scheduling fields need?

Several optional output fields of the scheduling tools in the Claude Agent SDK for TypeScript appear only on newer releases. The SDK bundles a Claude Code binary and its version tracks that binary, so a field that requires a given Claude Code version needs the SDK release with the same patch number or later. Choose your minimum version from the newest field that you depend on.

- **To confirm that a cancellation happened:** a `ScheduleWakeup` call with `stop: true` cancels pending wakeups and schedules nothing. Its output sets `stopped` to true from Claude Code v2.1.202 and counts the cancellations in `cancelledWakeups` from v2.1.206, with 0 meaning nothing was pending. Such a call leaves a recurring `/loop` cron in place.
- **To show a next run time:** `nextFireAt` on `CronCreate` and `CronList` needs TypeScript Agent SDK v0.3.299 or later and Claude Code v2.1.299 or later. On both tools it is expressed in epoch milliseconds with jitter included. In `CronList` it is never earlier than the call itself, because a job whose time passed without a run is given the call's time.
- **To tell wakeups from other deleted jobs:** `CronDelete` adds `endedLoopWakeup: true` beside the deleted job's `id` when that job was a wakeup, such as one set by `ScheduleWakeup`. This starts with Claude Code v2.1.321.
- **To display when a recurring job ends:** `CronCreate` reports that age as `maxAgeMs`, starting with Claude Code v2.1.330.
- **To separate standalone wakeups from loops:** `outsideLoop` on `ScheduleWakeup` is true when the wakeup that was set or cancelled isn't part of a `/loop`. It requires Claude Code v2.1.354 or later.

`CronCreate` can also return `otherOneShots`, whose stated condition concerns the job type: when the new job is one-shot, it lists up to 10 other session-only one-shot jobs that haven't fired.